The organization rule for Enterprise Frontier Safeguards (EFS) applies to promptable and non-promptable offerings alike. Serve all of your end customers, meaning your own customers, from an external organization, and keep it separate from the organization you use internally. Both kinds of offering can share that one external organization. On Claude Models on Google Cloud (Google managed) a separate project is used instead, and on Amazon Bedrock a separate account.